**Claude Cookbook zoom tool: who does the cropping, and what coordinates get passed?**

Your code does the cropping. The zoom tool in the Claude Cookbook's Python notebook "Giving Claude a zoom tool for reading fine image detail" is a self-contained tool that you implement and can lift into any project. Claude (the notebook uses `claude-fable-5`) calls it with four absolute pixel coordinates that mark a region:

```
zoom(x1, y1, x2, y2)
```

Your `handle_zoom()` implementation crops that region from the full-resolution original image and returns a magnified crop that fills the image budget, which is the model's limit on image size. Use pixel positions here, because Anthropic's vision coordinates guide recommends absolute pixel coordinates and recommends against normalized (0–1) ones.